An Anthropic Cookbook is meant to be mainly about doing, with explanation worked in deliberately alongside the action. That balance, which draws on the Diataxis framework, is set out in the anthropics/claude-cookbooks repository by a skill that reviews notebooks and scores them against a rubric. The skill is called cookbook-audit, and it sums up the balance under the heading "Content Philosophy: Action + Understanding".